**Decision guide: does your question belong in Claude's analytics chat?**

Analytics chat, available on Claude's Enterprise plan to accounts with analytics dashboard access, replaces clicking through dashboard tabs or exporting data with a typed question. Claude queries your organization's usage data and answers with a chart and a short summary. Use it when your question falls into one of these areas.

| You want to know about | Analytics chat covers |
|---|---|
| Active users and adoption | Daily, weekly, and monthly active users; week-over-week changes in key metrics; whether stickiness is going up or down |
| Spend | Daily spend; spend by model; Claude vs Claude Code spend; cost per active user; this month's spend at the current rate |
| Seats and users | Seat utilization rate; seats unused in 30 days; top spenders; least active users; pending invites |
| Groups and teams | Spend by group; value per seat; teams that doubled their Claude usage this month |
| Claude Code and Claude Cowork | Adoption of each; the percentage of users on Claude Code; the connectors that Cowork users use |
| Connectors and skills | Which connectors are in use; which skills are used most |

Choose a regular Claude conversation when the question is not about your organization's usage data. Analytics chat is scoped to that data, and Claude suggests starting a regular conversation if you ask something unrelated.

A task that depends on web search, a file upload, or a connector also cannot be done in analytics chat, because none of those three is available there. You can ask which connectors your organization uses, but Claude cannot use a connector inside analytics chat.